**Two agents, one tool: a research assistant and a refactoring bot compared**

Suppose a team ships two products on the Claude Messages API, and both declare the beta advisor tool (`advisor_20260301`, header `advisor-tool-2026-03-01`). In each, a lower-cost executor model generates most tokens and can ask a more capable advisor model for a plan. The amount of prompting they need differs.

| | Research assistant | Refactoring bot |
| --- | --- | --- |
| Starting point | Built-in tool description | Built-in tool description |
| Typical extra prompting | None | Two suggested blocks |
| Risk when unsteered | Usually covered by the default | Too few advisor calls |

The research assistant usually works as declared. The tool arrives with a description that nudges the executor toward the advisor near the beginning of complex tasks and whenever it meets difficulty, and research work typically needs nothing more.

Coding is where that default falls short. Without steering in the system prompt, executors tend to under-call the advisor in some domains, coding above all. Anthropic's suggested remedy is a block about when to call, followed immediately by a block about how to treat the advice. The pair goes at the front of the executor's system prompt, ahead of every other sentence that mentions the advisor. The goal is consistent timing and roughly two to three calls per task.

More calls are not the aim in themselves. Most of the advisor's value comes from the first consultation, while the approach is still open. For a refactor longer than a few steps, the timing block wants at least one call before the executor commits to an approach and one before it declares the job done. For a short reactive task, where the tool output just read determines the next move, it tells the executor that repeated calls are unnecessary.